**`URLElicitationRequiredError` (removed from MCP)**

`URLElicitationRequiredError`, code `-32042`, was a Model Context Protocol (MCP) error introduced in the 2025-11-25 specification revision. The 2026-07-28 revision removed it (SEP-2322), together with the `notifications/elicitation/complete` notification and the `elicitationId` field of URL mode elicitation requests, which dated from 2025-11-25 as well. In place of the error, servers return an `InputRequiredResult`, a result whose `resultType` is `"input_required"`.